**Briefing: connector management in the Claude Admin API**

On December 9, 2026, Anthropic published a Claude changelog entry titled "Manage connector requests through the APIs." It announced that admins on Claude Enterprise plans can now use the Admin API to manage connector requests and to list their organization's connectors. A connector request is an ask for a particular connector, which an admin can approve or deny.

*Who has access.* The connector endpoints were released as a beta, and they are offered on Enterprise plans. HIPAA organizations aren't included.

*What an admin can see.* Two lists are available through the API: the organization's connectors and its connector requests. The results include who asked for each one, so the admin knows the requester as well as the request.

*What an admin can decide.* A request can be approved or denied through the API. Denial carries a further choice: the admin selects whether the denial also blocks the connector. A request can therefore end in one of three ways, which are approval, denial without a block, and denial together with a block on the connector.

*What gets recorded.* According to Anthropic's announcement, every change an admin makes through the API is recorded on the compliance activity feed. An approval or a denial sent through the connector endpoints is such a change, so it appears on that feed.